A ski resort's lift-pass chatbot has three Claude Platform workspaces writing to one Amazon S3 bucket, and the cloud team wants them on a differently named bucket before winter. The workspaces use customer-owned storage with Enterprise Frontier Safeguards (EFS), which is in beta, so the move has two steps.

1. Create the new bucket and connect it, using its own CloudFormation stack or its own Terraform folder.
2. Open each of the three workspaces in the Claude Console, select the new bucket, and save.

The switch doesn't take effect immediately, so the team keeps the old bucket and Anthropic's access to it. An organization on Claude Platform on AWS has one thing to do first: ask its Anthropic account team before changing the bucket at all.